**One tool is missing from an SDK MCP server**

A tool can be absent from the list of a Model Context Protocol (MCP) server built with `createSdkMcpServer()` in the TypeScript Claude Agent SDK. From v0.3.286, this happens when the tool's input schema has no successful conversion to JSON Schema: the server omits the tool as it lists its tools, and the SDK emits a warning at that point. Under Node.js, look for a process warning whose code is `CLAUDE_SDK_MCP_TOOL_SCHEMA_UNCONVERTIBLE`.